**One workload identity per rule on AWS**

A Lambda function running as an IAM role and an EKS pod using a projected service-account token are identified differently, yet each can be given a Claude API federation rule that admits only itself. For the function, spell out the whole role ARN in the form `arn:aws:iam::<account>:role/<role-name>`. For the pod, write namespace and service account in full, for example `system:serviceaccount:inference:inference-worker`. Leave off any closing `*` in both cases. These strings go in `subject_prefix`, the matching field of the Workload Identity Federation rule.